**Decision guide: which Claude Cowork feature fits your account research habit?**

Sellers using Claude Cowork can choose among skills from the Sales plugin, projects, custom skills and scheduled tasks.

**You need intel on a company or a person.** Run `/account-research`. This Sales plugin skill comes structured to combine CRM history, public signals and notes on one page.

**You need to prepare for a particular sales call.** Run `/call-prep`, also part of the Sales plugin, for account context, attendee research and a suggested agenda.

**You research accounts regularly.** Create a project from your working folder, the folder on your machine that Claude reads from and writes to. Notes, instructions and memory then remain attached.

**The stock skill doesn't reflect how you work.** Plugin skills are meant as starting points. Either edit the skill with your own practices or save a finished task as a skill of your own:

```
Make what we've done in this task so far into a skill, or edit the /account-research skill with my feedback.
```

**Reps on your team produce briefs that differ from one another.** Share your customized `/account-research`. It carries your ICP (ideal customer profile), section order and opener style, so every rep follows one method and managers get a consistent brief whoever built it.

**You want briefs finished before prospecting begins.** Use a scheduled task. Open Scheduled in the sidebar, or ask Claude directly:

```
Set up a scheduled task for every Monday at 7am: run /account-research on the next five accounts in my target list and write each brief to the matching folder under Accounts.
```